The internal-comms skill in Anthropic's anthropics/skills repository lays out three steps for Claude to take when writing any internal communication. First, Claude is to identify the communication type from the request. Second, it is to load the appropriate guideline file from the skill's `examples/` directory, such as `examples/company-newsletter.md` for a company-wide newsletter. Third, it is to follow the specific instructions in that file for formatting, tone and content gathering. The steps appear in the skill's `SKILL.md` under the heading "How to use this skill."